On-demand compaction on the Claude API (beta `compact-2026-09-04`) leaves the removal of summarized messages to the client, and the API may not complain when the client forgets. Messages sent again behind the `compaction` block can be accepted. The model then reads that content twice, first as the summary and then word for word. On a model with preserved thinking, the thinking inside those messages and in the messages after them also becomes invalid. A request that succeeded is therefore no proof of a correct swap.